A campsite booking bot lets Claude call a reservation tool, and a validator written by the developer checks every call's arguments against the tool's JSON schema. She wants the platform to take over that work and asks what it stores in doing so.

Strict tool use in the Claude Messages API is the feature to use. It is switched on per tool:

```json
"strict": true
```

Strict tools run through the same grammar pipeline as structured outputs, so the retention is identical. Prompts and Claude's outputs are not stored. Only the JSON schema is cached, for up to 24 hours since it was last used. That makes the feature "Yes (qualified)" for zero data retention (Legacy ZDR and the beta EFS ZDR) and eligible for HIPAA readiness. Because the schema is the part that gets cached, protected health information must never appear in schema definitions.